**Q: The errors from the `ant` CLI dump a whole response body into my terminal, and the part I care about is one sentence. Can I trim the rest away?**

Add two flags to the command:

```bash
ant beta:agents retrieve --agent-id agent_011CZZVDfwpymJkThABEftc3 \
  --transform-error error.message --raw-output
```

`--transform-error error.message` reduces the API's error response to its `error.message` field, which is the human-readable part, and `--raw-output` prints that field without surrounding quotes. The line with the method, URL and status still comes first. One exception is worth knowing: when the `--transform-error` expression matches nothing in the response, the CLI falls back to printing the whole response body.